A purchasing manager sees a supplier listed with no purchase orders for the period and asks whether records have gone missing. Usually nothing is wrong at all. The data-consolidate skill in Anthropic's Claude for Manufacturing plugin calls this Class 6, a genuine one-sided record. Its other examples are a part in the ERP that has never been produced and a machine in the CMMS (the maintenance system) that appears in no production record. An item master legitimately contains parts that are not currently running. The class is detected when the key is well-formed, no normalization of the key produces a match, and the absence is consistent with the record's own type and dates. The skill proposes no fix and follows the rule "Report, do not alarm," unless another source contradicts the record.